**A quick follow-up message can hide a refusal**

Say that the agent refuses while one of its scripts is busy, and you send a message that the agent reads right away. In Claude Managed Agents (beta) with async tools, you won't find that refusal in any event. While the script was working there was no report, and the message was read before one could be made. The reason is that a single kind of event reports a refusal: the idle event.